**Which Claude account closes, and at what point**

Because the closing process starts from your Team or Enterprise organization account, under Settings > Account > Close your personal account, you might worry that the organization account is at risk. It stays as it is; the personal account is the one that goes. Nothing closes until you confirm, and after that there is no way back. In the "Start fresh" path, which brings no work into the organization, that last irreversible step is confirming and clicking "Delete account."